**Q: I came across something called CodeRabbit while browsing the Claude marketplace. What is it for?**

CodeRabbit is a plugin for code review. Its listing in the Claude marketplace sums it up as "AI-powered code review in Claude Code, powered by CodeRabbit," and the purpose of the plugin is to bring that review directly into Claude Code. After you have installed and authenticated the CodeRabbit CLI, which the plugin requires, you can ask for a review of your code changes from within Claude Code by running `/coderabbit:review`. The findings come back grouped by severity level.